The `/draft-response` skill of Anthropic's customer-support plugin lists five cases in which a support agent should escalate to their manager. Three come from the customer: a threat to cancel or significantly downsell, a request for a policy exception the agent can't authorize, and a request for direct contact with leadership. The other two are an issue left unresolved longer than the SLA (service level agreement) allows and an error by the agent that needs senior involvement to resolve.